Enabling the crawl sweep in the ai-governance-legal plugin takes running `/ai-governance-legal:cold-start-interview` and supplying the path to the outputs folder. Until that is done, and while `[PLACEHOLDER]` remains under `## Outputs` in the plugin's CLAUDE.md config, a user can still describe a proposed AI practice and have it compared with the current AI policy as a direct query. This fallback is written into the policy-monitor skill of Anthropic's claude-for-legal repository.